# Welcome letter to a new engineer on the appliance help desk built with Claude

Here is how our assistant uses Claude Platform, in the order you will meet the pieces.

Customers write in Spanish, Polish, Korean and more. We lean on multilingual support: Claude works in many languages, and its performance is strong relative to English.

Answers come from product manuals, which we send as PDFs. Much of a manual's value lies outside its paragraphs, in wiring pictures, temperature charts and parts tables. PDF support lets Claude read those along with the text.

Our human agents review answers before sending difficult ones. The Citations feature makes that quick, because each claim Claude makes about a manual cites the exact passage that supports it.

House procedures, such as the order of questions for a leaking dishwasher, are packaged as Agent Skills. A Skill bundles instructions, metadata and optional scripts for reuse, and Claude uses it automatically when it is relevant to the task.

You will also see the effort setting. It determines how many tokens Claude spends on a response, trading thoroughness for token efficiency. A chat may open with a question about store hours and turn into a real fault diagnosis. At that point we use per-message effort, a per-message `output_config` that changes the level for the later turns and keeps the prompt cache.

Finally, two similar names come up in configuration discussions. Both are data residency controls. Inference geo determines where model inference runs, and workspace geo determines where data is stored at rest. When someone says "the geo," ask which of the two they mean.